`effort` is one of four Claude API request elements that the preserved-thinking check ignores; the other three are `max_tokens`, `tool_choice` and `cache_control` markers. That check, run by some models, ties each thinking block to the conversation that produced it, and adjusting any of the four does not fail it. The exemption covers the check only. For prompt caching, a different top-level `effort` from one request to the next should be treated as starting the cache over, and the same holds for a change to `thinking`.